**My PHP loop stops when a page has fewer rows than `limit`. That's always meant "done" elsewhere, but I'm missing plugins.**

That stopping rule fails here. In the Claude Enterprise Plugins API, List plugins (`GET /v1/organizations/plugins`) might return a short page, or even an empty one, while the `next_page` cursor is still set. Stop only when `next_page` is `null`.

The list iterators in every SDK except PHP allow for this and request another page while `next_page` is set. The CLI does too, except with `--format raw`. In PHP and cURL, paging is your job: request each page yourself and pass its `next_page` value as `page` on the following request.